Anneke maintains monorepo tooling whose agent moves between package folders, reacts to edited config files and sometimes works in a separate git worktree. She treats the paths in all three responses as optional extras, and for one of them that is wrong.

In the TypeScript Claude Agent SDK, `CwdChanged` and `FileChanged` hooks can return `watchPaths`, an optional array of strings, inside `hookSpecificOutput`:

```typescript
return {
  hookSpecificOutput: {
    hookEventName: "CwdChanged",
    watchPaths: ["/repo/packages/web/config.json"],
  },
};
```

The `WorktreeCreate` hook is the exception. Its `hookSpecificOutput` has a required `worktreePath`, which is a single string:

```typescript
return {
  hookSpecificOutput: {
    hookEventName: "WorktreeCreate",
    worktreePath: "/repo-worktrees/feature-login",
  },
};
```

Anneke may leave `watchPaths` out for directory and file changes, but a `WorktreeCreate` output must name its path.